Diego supports two product teams, each with its own workspace, and he is about to save an MCP server token for only one of them. He reads the AWS address over and over and finds a region and a vault ID but no place for a workspace:

```bash
https://aws-external-anthropic.$AWS_REGION.api.aws/v1/vaults/$VAULT_ID/credentials
```

On Claude Platform on AWS, the example for Create a Credential, the Managed Agents beta call that stores a credential in a vault, specifies the workspace in a request header instead of the URL:

```bash
-H "anthropic-workspace-id: $ANTHROPIC_AWS_WORKSPACE_ID"
```

Diego sets `ANTHROPIC_AWS_WORKSPACE_ID` to the ID of the team's workspace and adds that line to his curl command, next to the AWS SigV4 signing options and the `anthropic-beta: managed-agents-2026-04-01` header. Google Cloud (Anthropic managed) does this differently: there the workspace ID is a segment of the URL path.